**Q: Zoom plugin for Claude: which commands cover authorization, meeting flows and recording bots?**

Three slash workflows in the Zoom plugin (`partner-built/zoom-plugin` in `anthropics/knowledge-work-plugins`) cover those jobs, one each.

For authorization, `/setup-zoom-oauth` chooses the auth model, scopes and redirect flow for a Zoom app. For meetings, `/build-zoom-meeting-app` builds an embedded or managed Zoom meeting flow. For bots, `/build-zoom-bot` builds bots, recorders and real-time meeting processors, so a recorder belongs with that command.

All three are implemented as skills under the plugin's `skills/` directory, in `skills/setup-zoom-oauth/SKILL.md`, `skills/build-zoom-meeting-app/SKILL.md` and `skills/build-zoom-bot/SKILL.md` respectively.